**Anthropic banned one of our end customers' user profiles. They're asking how long they have to wait it out. What do I tell them?**

Waiting won't help. On Claude Platform, a ban on a user profile has no end date, and the end customer can't clear it. It means Anthropic has stopped serving that customer where the ban applies and doesn't plan to serve them there again.

Your customer may be thinking of a restriction, the other kind of enforcement action Anthropic can place on a user profile. A restriction limits how Anthropic serves the end customer until it ends, and some of that customer's requests might still succeed in the meantime.